Where does the `auto` setting go when a Claude Managed Agents (beta) agent mixes built-in and developer-defined tools? For the built-in set it goes one level down, as in `default_config: { enabled: true, permission_policy: { type: "auto" } }` on the `agent_toolset_20260401` entry. For a `type: "custom"` tool such as `run_tests` it goes beside `name`, `description` and `input_schema`, with no `default_config` around it. In the TypeScript call `client.beta.agents.create()`, the field in both spots is `permission_policy`.